**Does `session.status_idle` always mean the turn is over?**

*I'm writing a Python event loop for self-hosted Claude Managed Agents, and I break on every idle event, as the first example in the hosted Session event stream guide does. Fine?*

No. That example closes the stream at any pause, so it's the wrong starting point for a self-hosted server. When the idle event's `stop_reason.type` is `requires_action`, the session has only paused for a tool call, and your loop should keep reading:

```python
for event in stream:
    match event.type:
        case "session.status_idle":
            if event.stop_reason.type != "requires_action":
                break
        case "session.status_terminated":
            break
```

Here `stream` comes from `client.beta.sessions.events.stream(session_id)`. Custom tool calls and confirmation requests need an answer from your code. A `bash` call that no worker takes for about 3 minutes pauses the session until a worker returns the result.